**How do I delete a single metadata key from an agent and keep the others?**

Send that key with a null value. In Claude Managed Agents (beta), an agent's `metadata` is merged at the key level on update: keys in your request are added or overwritten, and keys missing from your request stay as stored. Omitting a key therefore never removes it. An explicit `null` does, written as `None` in Python:

```python
client.beta.agents.update(
    agent.id,
    metadata={"team": None},
)
```

This call removes `team` and leaves every other metadata key alone. You don't have to resend the keys you want to keep.